**How do I know a delete really went through?**

*I'm scripting deletions for a Claude Enterprise organization with the Compliance API and expected an empty body on success. What should my script check?*

A successful delete does return a body: a small confirmation envelope holding an `id` and a `type` discriminator, which names the kind of result. Deleting a chat produces this:

```json
{
  "id": "claude_chat_01H5CWunD7RpVJ5bHa8RCkja",
  "type": "claude_chat_deleted"
}
```

Have the script inspect `type` before it marks the deletion as confirmed. For Delete chat, the expected value is `claude_chat_deleted`. For the file, project document, and project endpoints, take the exact `type` value from each endpoint's response schema in the API reference.